Late on a Friday, Hye-jin is debugging a job that cannot reach a server. She spots one line in the firewall configuration that seems to control how strict it is and thinks about changing it to get the job passing.

That line, in `.github/egress-firewall.yaml` of the GitHub repository anthropics/claude-agent-sdk-typescript, is:

```yaml
mode: enforce
```

The file is the network allow list for workflow jobs that call Claude: it names the hosts those jobs may reach, besides any that GitHub's firewall allows by default. According to the repository's `CLAUDE.md`, `mode: enforce` "is what makes the firewall block the rest," and the file says to keep it. If her job needs another host, Hye-jin adds that host to the list, following the file's header, and leaves the mode untouched.